On Claude Team and Enterprise plans, the PubMed connector is added for an organization by an Owner. The Owner opens Admin settings > Connectors and clicks "Browse connectors". From there, the Owner clicks "PubMed" and finishes by clicking "Add to your team". This connector links Claude to the PubMed database of biomedical literature maintained by the U.S. National Library of Medicine.